Leaving DNS work for launch day can delay a Linked billing app (Claude Platform OAuth, beta) by two days. Publishing can require a DNS record that proves control of the app's domain, and DNS changes need up to 48 hours to take effect. You don't have to begin the submission to learn what the record is. Open the app's page in the Claude Console, find the checklist, and use its **Prove your domain** step, which sets the homepage and hands you the record in advance.